**Q: People at work keep mentioning "Claude for Intune." What is that, and how does it relate to the Claude iPhone app?**

Claude for Intune is the managed version of Claude for iOS, and it is for Enterprise plans. The distinction matters when it comes to updates. If your organization installed Claude for Intune through Intune, your IT team controls when it updates.

With the regular Claude for iOS app, you can update manually when the latest features are missing: open the App Store, tap the "My Account" button or your photo at the top of the screen, scroll down to the pending updates, and tap "Update" next to Claude for iOS.